**The pricing `multiplier` in Claude Code 2.1.271**

The `multiplier` value gained support for numbers above 1 in Claude Code 2.1.271, with 10 as the upper limit. This support was added in two places: the `modelPricing` managed setting and the `pricing` block of the Claude apps gateway. Its stated purpose is marked-up internal chargeback rates.